**Q: I went hunting for a non-Python version of the chat screen in Anthropic's customer support agent guide and found nothing. Did I miss it?**

You didn't miss it. The user interface in that walkthrough is built with Streamlit, a Python framework, so the UI code in `app.py` is shown in Python only.

The part meant to travel is the `ChatBot` class, which you can port to any language. It encapsulates the interactions with the Anthropic SDK and has two main methods: one that calls the Claude API to generate a message (`generate_message` in the Python version) and one that processes each incoming user input (`process_user_input`). Reproduce that class in the equivalent module for your language and connect it to a front end of your own.